**`requests`, `total_tokens`, and `model: null`**

`requests` and `total_tokens` are metrics that the Usage and Cost Analytics API (beta) adds over Claude's legacy Usage and Cost API. `requests`, a request count, is on both the usage and cost endpoints, while `total_tokens` is on usage rows. The Analytics API also reports code execution, which appears as usage rows with `model: null`. The legacy usage report didn't include code execution, and the legacy API had no request counts.